**Which model a Claude Code member gets when the usual default is excluded**

A member whose account type defaults to Opus 5.6 or Sonnet 5.6 lands on version 5.5 when the allowlist leaves out that default but allows 5.5. In other cases of an excluded default, the member gets the earliest entry in the list that they are able to use. Claude Code applies this switch when `enforceAvailableModels` is enabled alongside `availableModels`. Admins should include a model usable by all members, because a member without one can, with prefix matching left at its default, end up on an unlisted model by choosing Default.